**Migration notes: Git tooling and environment setup after Claude Code 2.1.251**

Teams with scripts around commits, GitHub tokens or temporary directories had three items to check after Claude Code 2.1.251 (August 28, 2026).

| Area | What 2.1.251 did | Where it applied |
|---|---|---|
| Commit trailer | Defaulted to `Co-Authored-By: Claude Code` | Active model not recognized as a Claude model |
| Footer PR badge | Called the GitHub API directly in place of `gh pr view` | Bedrock, Vertex, Foundry, and sessions with telemetry off |
| Project `env` block | Stopped setting config and temp directory variables | Project-level `.claude/settings.json` |

The commit trailer is the attribution line on a commit. A team that ran a third-party model behind a custom `ANTHROPIC_BASE_URL` saw the new default wording, so any script that matches trailer text should allow for it.

For the pull request badge, the direct API call went through `gh auth token`, `GH_TOKEN` or `GITHUB_TOKEN`. A machine image built for Bedrock, Vertex or Foundry users should make one of those available.

Five variables could no longer be set from a project's `env` block: `CLAUDE_CONFIG_DIR`, `CLAUDE_CODE_TMPDIR`, `TMPDIR`, `TMP` and `TEMP`. A repository that depended on them had to move the values to the shell, to user settings or to managed settings. For example, in a shell:

```bash
export CLAUDE_CODE_TMPDIR=/var/tmp/claude
claude
```